**Decision guide: SQL tools or metric tools in the dbt plugin for Claude**

The dbt plugin in the Claude marketplace (claude.com/marketplace/plugins/dbt) is described as "Explore, query, and build with dbt projects", and it lets users discover, query, run and manage dbt projects directly from Claude. For the querying part, the tool list on the marketplace page contains two groups. The page gives tool names without individual descriptions, so the names are the guide to choosing between them.

*When the request is about SQL.* Two tools carry general SQL names: `execute_sql` and `text_to_sql`. A user who already has a statement to run would look to the first. A user who starts from a question written in words would look to the second.

*When the request is about metrics.* Seven tools have names that refer to metrics, saved queries, dimensions or entities:

- `list_metrics`
- `query_metrics`
- `get_metrics_compiled_sql`
- `list_saved_queries`
- `get_dimensions`
- `get_dimension_values`
- `get_entities`

Someone who does not yet know which metrics a project offers would start from `list_metrics` or `list_saved_queries`. Someone who knows the metric and wants a result would go to `query_metrics`. The names `get_dimensions`, `get_dimension_values` and `get_entities` point to the dimensions, their values and the entities in a project.

*When the request touches both.* One tool in the metric group also has SQL in its name: `get_metrics_compiled_sql`. Counting it, three of the plugin's listed tool names contain `sql`.